**A typo blocks one tool while the connector stays**

At a property management firm, the ticketing connector still appears in Claude Desktop, but one of its tools never runs. Hamid, the administrator, also sees a configuration error. He had typed `deny` as that tool's rule.

The rule lives in `toolPolicy`, a map from tool names to permissions inside a `managedMcpServers` entry, the managed configuration key for administrator-deployed MCP servers. Its valid values are `allow`, `ask` and `blocked`. In Claude Desktop v2.37337.1 (2026-10-13), any other value began to block that tool, and a `toolPolicy` that is not a map of tool names blocked every tool of the server. The entry was kept, with a configuration error, instead of being dropped.

Hamid replaces `deny` with one of the three valid values. Had every tool been blocked, he would have checked that `toolPolicy` was a map of tool names.